**A Messages API feature that Managed Agents doesn't share**

After months of direct API calls, a market research tool is being rebuilt on Managed Agents. The old code had one line that made refused prompts continue on another model, and the developer is looking for where that line goes in the new design.

It has no place there. The line was the `fallbacks` field of server-side fallback, the beta that reruns a refused request on a second model within the same call. Server-side fallback is available only on the Messages API. With Managed Agents, the refused turn has to be handled another way, as Anthropic's guidance on refusals and fallback describes.

Any part of the tool that still calls the Messages API on a supported model, such as `claude-opus-5-5`, can keep `fallbacks` along with the `server-side-fallback-2026-07-01` beta.